Better collaboration between departments, built on one shared source of truth, is the effect that Anthropic's case study attributes to companies rolling out a single meeting intelligence platform across their whole organization. In these deployments the platform took the place of specialized tools that had been producing information silos. The Claude-powered product that companies were adopting in this way is Circleback.